`sshClientPath` and `sshTransport` together make Claude Desktop 3.6556.1 or later connect SSH remote sessions with the OpenSSH client of Git for Windows, on single-user Windows devices. First install the client, since a device that lacks the file fails every SSH connection and the built-in SSH client doesn't take over. Next, allow the client, the `ssh-keygen.exe` beside it, and Claude Desktop's sign-in helpers in application control policy. Then, in machine policy (`HKLM\SOFTWARE\Policies\Claude`), set `sshClientPath` to the client's absolute path and `sshTransport` to `system-openssh`.